The worker container in a self-hosted Claude Managed Agents sandbox pod on Kubernetes, installed by the `cma-sandboxes` Helm chart, tests its network isolation when it starts. It tries the cloud metadata address and the cluster's API Service address, and it refuses to run when it can connect to either. The test is narrow: it does not look at the control plane's own endpoint or at any other range belonging to the operator.